# Design note: what is fixed when, in a Claude Managed Agents service

This note describes a service built on Claude Managed Agents, which is in beta (`managed-agents-2026-04-01`). It sorts decisions by the time at which they are made.

**At setup time: the agent.** The Agent is the persisted config containing the model, system prompt, tools, MCP servers and skills. The service defines it as a file under version control and syncs it with `ant apply`, a CLI command. That command records the resulting agent ID in `claude-lock.json`, which gives the runtime code a place to find it.

**At the start of each run: the session.** The runtime loads the ID and calls `sessions.create()`, producing a Session that references the agent. Managed Agents provisions a container for that session as the agent's workspace. Any `vault_ids` must be chosen at this point, because they attach only at session creation.

**During the run: events and adjustments.** Responsibilities fall to three parties:

| Party | Responsibility |
|---|---|
| Anthropic's orchestration layer | Runs the agent loop |
| The session's container | Executes the agent's tools: bash commands, file operations, code |
| The service | Reads streamed events, sends user messages and tool results |

The loop does not run in the container, which is the place where tools execute.

A running session can still be adjusted in a limited way. If it needs a different set of `tools` or `mcp_servers`, the service calls `sessions.update()`. That change applies to the one session and does not modify the agent object that the file defines.